**What does "effort" mean on Claude Platform? I saw the word in a feature list and it sounds vague.**

It has a concrete meaning: effort is the feature that controls how many tokens Claude spends on a response. The trade is between thoroughness and token efficiency. Spending more tokens favors a thorough response, and spending fewer favors efficiency at some cost in thoroughness.

Think of two jobs in one product. Tagging a short customer comment is a place where you might prefer token efficiency. Reviewing a tangled piece of code is a place where you might accept more tokens in exchange for thoroughness. Effort is the control for choosing where on that trade Claude's response should sit.